**A Claude API log line shows `invalid_request_error` beside a 4XX status that isn't 400. Bug in our logging?**

Probably not. The usual pairing is status 400 with `invalid_request_error`, which signals an issue with the format or content of your request. The Claude API might also use that type for other 4XX status codes, namely ones without their own listed type. The listed ones are 401, 402, 403, 404, 409, 413 and 429, each with a type of its own, such as `not_found_error` for 404.

Log the HTTP status and the error type as separate values, and don't derive one from the other. The `message` in the JSON `error` object is worth logging too, since it may name the problem with the request.